**Q: We're deciding whether our agent should support the Model Context Protocol. What does the agent itself get out of it?**

Access to an ecosystem. For an AI application or agent, MCP (Model Context Protocol) opens up an ecosystem of data sources, tools and apps. That access has two effects: it enhances what your agent is capable of, and it improves the experience for the end-users who rely on it. MCP is an open-source standard for connecting AI applications to external systems, so supporting it is how your agent gets to reach those data sources, tools and apps in a standardized way.